Epic, the healthcare technology company behind MyChart, was seeing wide AI use among the organizations it works with, according to its SVP of R&D, Seth Hain. Speaking at Anthropic's "The Briefing: Enterprise Agents," he said 85% of those organizations were already using AI in production. Hain cited the figure as a sign that things were "moving quickly" while discussing what was ahead for healthcare and AI.